**`individual_auth_distinct_user_count` and `managed_auth_distinct_user_count`**

`individual_auth_distinct_user_count` and `managed_auth_distinct_user_count` are user counts returned by Get Connector Usage in the Claude Enterprise Analytics API. As reported on November 20, 2026, both could omit some users of chats that the new session counting rule had reached, which could make them lower. Other counts from the connector, skill, and plugin usage endpoints could move in either direction. A fix reported live on November 23, 2026 restored most of the omitted users for most organizations, for data from November 19, 2026 (UTC) onward.